Cost reports and progress indicators need different numbers from the Claude API. A progress indicator can work from approximations, so it can add up the beta `estimated_tokens` values that stream in `thinking_delta` events under the `thinking-token-count-2026-05-13` header. A cost report needs the tokens that were billed, and the streamed estimates of Claude's reasoning don't supply that figure. The billed count is in the response's `usage`.